The smallest saving and the smallest score loss landed at the same effort level: at `high`, the newer model was 20% cheaper per task and 4.7 points lower. It was 54% cheaper and 7.0 points lower at `medium`, and 61% cheaper and 5.8 points lower at `low`. Each loss was measurable, since every 95% interval stayed clear of zero. This is how pre-release Claude Fable 5.2 compared with Claude Fable 5.1 in Anthropic's runs on the 44 fully graded DeepResearch Bench II research tasks.